**Q: Is Linked billing AWS-only on the identity side? Every example I've heard mentions AWS.**

AWS is one option among several. With Linked billing, in beta on the Claude API, your back end proves its identity through Workload Identity Federation: it presents short-lived tokens signed by an issuer of your own. That issuer can be AWS, Google Cloud, or Kubernetes, for example. If your provider isn't among the listed identity providers, any OpenID Connect provider can be registered as a federation issuer.

To add an issuer, open your app's **Client authentication** tab in the Claude Console, click **Register a new issuer**, complete the form, and click **Register**.